The `review-proposals` skill in Anthropic's `commercial-legal` plugin (anthropics/claude-for-legal repository) sets a condition on the Accept and Edit options for a playbook update proposal. Before writing anything, Claude is instructed to show the exact diff to the practice profile, `~/.claude/plugins/config/claude-for-legal/commercial-legal/CLAUDE.md`. The change is to be applied only after the attorney explicitly confirms it.